Some Claude API agents begin nearly every task by asking for the same tools, for example a lookup of the record that the task concerns. If the application can predict those requests, it doesn't have to wait for the model to make them. It can execute the tools ahead of the initial request and include their output in the opening user message. This agent-loop change is called prefetch.